`policy_settings` is the Claude Code `ConfigChange` hook source for `managed-settings.json` and files in `managed-settings.d/`. When one of these managed settings files changes on the machine, the hook fires, which makes it usable for logging the edit. Any blocking decision that the hook returns is ignored, so enterprise-managed settings always take effect. Server-managed settings are different: no `ConfigChange` hook runs when they arrive or refresh.